A dental-supply distributor has Claude operate a vendor's ordering screens with mouse and keyboard. The bot has run on Amazon Bedrock with Claude Opus 5.5 without trouble. Now the company is moving it to Google Cloud, and the unchanged request comes back with a 400 error.

The computer use tool version is the difference. When Claude Opus 5.5 launched on September 22, 2026, the earlier `computer_20251124` tool kept working on Amazon Bedrock. On the Claude API and on Claude Models on Google Cloud (Google managed), that tool returned a 400 error with this model, and computer use required the `computer_toolset_20260801` toolset.

The migration therefore includes replacing `computer_20251124` with `computer_toolset_20260801` in the Google Cloud deployment. The same replacement would be needed for calling Claude Opus 5.5 directly through the Claude API.